**`autoFocus` in a Claude Code mod**

`autoFocus: true` marks the control that has the focus when a Claude Code mod's pane opens. The only accepted value is `true`, so the prop is left off every other control rather than set to `false`. A JavaScript example from a notes pane, where `addNote` is the mod's own function:

```javascript
Input({
  key: 'new-note',
  label: 'Note',
  value: '',
  autoFocus: true,
  onSubmit: addNote,
})
```

In the VS Code extension the prop does nothing. The control draws as if it were omitted, and the code needs no change.